**Briefing: selected findings by severity in the Zoom Video SDK Windows samples**

*Background.* The Zoom plugin in Anthropic's knowledge-work-plugins repository includes a Windows UI integration guide that reviews four Zoom Video SDK projects: a native Win32 sample, a C++/CLI wrapper that exposes the native SDK to C#, and WinForms and WPF samples. Findings are graded medium, low or info. This briefing covers audio timing, subscription handlers, WPF bitmaps and Win32 housekeeping.

*Medium.*

1. **Audio at join time (Win32 and wrapper).** Both set `sessionContext.audioOption.connect = true` during join, which may miss audio callbacks. The guide's remedy is to set it to `false` and call `startAudio()` from the `onSessionJoin` callback.
2. **Unsubscribing with a null delegate (wrapper).** The call `unSubscribe(nullptr)` should instead receive the delegate that made the subscription.
3. **Leaked handler (wrapper).** `RemoteVideoHandler` leaks memory. It should be stored, then deleted in `UnsubscribeFromUserVideo`.
4. **PNG conversion (WPF).** Lines 384-395 convert bitmaps by way of a MemoryStream and PNG. For speed, the guide prefers `Imaging.CreateBitmapSourceFromHBitmap`.

*Low, in the Win32 sample.* Thread safety is absent on a global pointer, which calls for a mutex or thread-local storage. Initialization is followed by an arbitrary `Sleep(100)`, where a callback-based readiness check is recommended. Cleanup should also be added in `WM_DESTROY`, since `main.cpp` has no handler for it.

*Info, in the WPF sample.* No text is drawn on the `WriteableBitmap` error bitmap (lines 493-527), and the guide suggests considering `DrawingContext`.